An engineer at a game studio is forecasting the Claude API bill for an agent that patches build scripts. His spreadsheet multiplies every prompt token by the base input price, and he wonders whether Anthropic's per-task costs on its SWE-bench Pro coding subset were computed the same way.

They weren't. Anthropic prices those costs as a customer's organization is metered, with prompt caching, the feature that reuses repeated context across requests. For each request, the prior prompt counts as a cache read and the new tokens count as a 5-minute cache write. The counts come from the runs' own usage records and were checked against a customer ledger. Claude Fable 5.2's costs apply this metering to per-attempt totals and are estimates.

To compare like with like, he should split each request into prior prompt and new tokens and price them at his model's rates. Cache-read prices differ by model.